**Will the helper's work survive a long day and a reboot?**

Fatima, a graduate student, has spent hours on simulation code in Claude Code. A helper analyzed her numerical solver that morning. The main conversation has since been compacted to free up context, and her laptop needs a restart. She is copying the helper's notes into a text file just in case.

The copying isn't needed for the helper to continue. It is a subagent, an assistant with its own context window, and Claude Code stores subagent transcripts in separate files, so compaction of the main conversation leaves them unaffected. The transcripts also persist within their session.

After restarting Claude Code, Fatima resumes the same session and asks Claude to resume the subagent. Transcripts are deleted after the `cleanupPeriodDays` retention period, 30 days by default.